**Q: Reading a flagged message through the Compliance API with an access token. No API key involved. Why am I getting a 401?**

The token is what failed. A flagged message read in the Compliance API that sends an access token does not need an API key, so leaving the key off is fine for this request. The read returns a 401 error when the access token is invalid, has expired, or has been revoked.

Those are the three conditions to check. The usual 401 advice about Compliance Access Keys and Admin API keys, such as re-enabling a disabled key, concerns key-based requests. If you escalate to support, include the value of the `request-id` response header.